**Grade, revise, repeat, with a limit**

A draft gets written, then reread against a rubric by an agent that has no view of how the author reasoned. Two results are possible: a pass, or a per-criterion list of what is missing. After a list of gaps the author makes a revision and the check happens again. The repetition is bounded, because you choose a cap on it. This grade-and-revise loop between a writer agent and a grader is how Outcomes works in Claude Managed Agents (beta).